After pushing Claude for Government settings to a fleet, an IT administrator needs to know whether Claude Desktop on a given device picked them up. The sign-in screen gives the first answer: the claude.ai choice should be hidden, and the screen should offer **Sign in with your organization**. To see exactly which configuration the app loaded, the administrator can open the Help menu and get the diagnostic report.